**Sending a recurring Claude report to another Slack channel**

A team might set up a weekly digest in #eng-announce and want it to appear in #product-announce. That works only if both channels are public, they share a workspace, and Claude has been added to the destination. Readers there can tell where the post originated, since Claude marks it with the name of the originating channel. Otherwise, a job's output lands in its home channel, where members can see it. These posting rules govern Claude Tag routines, the standing jobs Claude runs for a channel.